**Word and Excel files: can they go in a `document` block?**

No. The `document` content block in the Claude Messages API doesn't support some file types, and .docx and .xlsx are two examples. For a file in an unsupported format, convert it to plain text first, then include the resulting content directly in the message content.

This matters if you plan to use the citations feature, which returns the passages behind Claude's claims. Citations support three document types: plain text, PDF, and custom content. A Word document or an Excel workbook isn't one of them in its original format, so your application needs a conversion step before it makes the request.